# How to enable only two MCP tools with the Python SDK

This procedure uses the MCP connector, a beta feature of the Claude Messages API that connects to remote Model Context Protocol (MCP) servers, to give Claude Opus 5.6 an allowlist of calendar tools.

1. Define the server in `mcp_servers`. Keep its `name` short and limited to ASCII letters, digits, hyphens and underscores, as in `example-mcp` or `google-calendar-mcp`. That avoids the `mcp_server_name_invalid` error that applies on Claude Opus 5.6 and Claude Sonnet 5.6.
2. Add an MCP toolset to `tools`. This entry governs which of the server's tools are enabled and how, and it needs `"type": "mcp_toolset"` plus `mcp_server_name`.
3. Set `enabled` to false in `default_config`, so that all tools start off.
4. Name the wanted tools in `configs` and set `enabled` to true for each.
5. Send one MCP beta header that your platform accepts.

```python
client = anthropic.Anthropic()

response = client.beta.messages.create(
    model="claude-opus-5-6",
    max_tokens=1000,
    messages=[{"role": "user", "content": "What tools do you have available?"}],
    mcp_servers=[
        {
            "type": "url",
            "url": "https://example-server.modelcontextprotocol.io/sse",
            "name": "google-calendar-mcp",
            "authorization_token": "YOUR_TOKEN",
        }
    ],
    tools=[
        {
            "type": "mcp_toolset",
            "mcp_server_name": "google-calendar-mcp",
            "default_config": {"enabled": False},
            "configs": {
                "search_events": {"enabled": True},
                "create_event": {"enabled": True},
            },
        }
    ],
    betas=["mcp-client-2025-11-20"],
)
```

Only `search_events` and `create_event` are enabled. The pairing of servers and toolsets is validated in both directions: `mcp_server_name` has to match a defined server, and each defined server has to be referenced by one toolset, no more and no fewer. A second server therefore needs its own toolset.